Forty product pages on Omar's bicycle parts site need the short headline and summary that appear in search results, plus machine-readable markup. As the only developer, he worries about text that runs too long or omits the terms each page targets.

With the Rampify plugin from the Claude marketplace, Omar can generate title tags, meta descriptions and JSON-LD schema inside Claude. What gets generated is validated against length and keyword rules, which covers both of his worries. Rampify can also audit a page's content against its target keywords, so he can check the body text of a page as well as its tags. The plugin's tool list includes `generate_meta`, `generate_description` and `generate_schema`. To use any of this, Omar needs a Rampify account, which is free to start, with his site added.